**`claude_code_security_webhook_created`**

The `claude_code_security_webhook_created` activity appears in the Claude Compliance API feed (`GET /v1/compliance/activities`) and records that a Claude Code Security outbound webhook was created. Besides `actor`, it has two required fields: `url`, a string, and `webhook_id`, the tagged ID of the webhook. The optional `scan_project_id` holds the tagged ID of the scan project. For an organization-wide webhook, `scan_project_id` is null.